Starting a workflow run in Claude Managed Agents (beta) involves no request for approval. A workflow is a program the agent writes to run many agents, and a run is one execution of it. The agent writes the workflow and launches the run within a single turn. If you want to review the plan before anything executes, instruct the agent to describe the run and then wait until you approve it.